Priya maintains a desktop assistant that talks to several Model Context Protocol (MCP) servers, and her logs show it asking the same server for the same tool list dozens of times an hour, almost always getting an identical answer. She already listens for change notifications and wonders whether keeping local copies would conflict with them.

It would not. The MCP specification, version 2026-07-28, supports caching for some results, so that a client can keep a response and cut down on unnecessary re-fetching. Caching is complementary to change notifications, and the two mechanisms can coexist. Priya's client can store a `tools/list` response, reuse it for as long as the server's `ttlMs` hint says it is fresh, and drop it as soon as a `notifications/tools/list_changed` message arrives. Not every result qualifies, so her client should follow the caching hints that the server attaches.